**Q: I prepaid for a year of Claude Pro and most of it is left. If I switch to Max, is that money gone? I also moved house recently, if that matters.**

The money isn't lost in the normal case. When your remaining annual Pro balance is greater than the Max plan price, the remaining balance becomes an account credit that is applied to future subscription costs. Your move may matter, however. The credit requires that the billing address used to buy Max is the same as the one on your previous subscription. If your billing address has changed, you need to cancel Pro and wait for its subscription end date before signing up for Max with the new address.